**Q: Which part of the AI Lawyer plugin for Claude handles "what does the law say" questions, and does it show where the answer comes from?**

The legal-research skill handles them. As described on the Claude marketplace listing, it researches a legal question with AI Lawyer and reports the answer with its sources and its limits, so the report is meant to show both where the answer comes from and how far it extends. The skill is intended for cases when the user asks what the law says, how a rule usually works, or what the options are in a legal situation. Reviewing a particular contract kept in AI Lawyer is assigned to a different skill in the plugin, contract-review.